Marisol administers her nonprofit's Zoom developer account. A volunteer who built an app for use inside Zoom meetings sent her a list of web addresses and asked her to approve them so that the app would load. She doesn't know where that setting lives.

The setting is the Zoom App's domain allowlist, the set of domains from which the Zoom client will load URLs. The Zoom Apps architecture guide in the Zoom plugin's zoom-apps-sdk skill gives its location:

Marketplace -> Your App -> Feature -> Zoom App -> Add Allow List

"Your App" stands for the volunteer's app, so Marisol opens it in Marketplace, goes to Feature, then Zoom App, and uses Add Allow List to enter the domains. The step matters because, without it, Zoom's embedded browser shows a blank panel with no error.